Before imported history is copied into the local session store of Claude Desktop on third-party (3P), the user sees a summary of what the import will add, whether claude.ai chats and projects, local tasks and Code sessions, or both. The copy starts when the user clicks **Import**. The summary and that button belong to the import wizard's third step, **Review**.